### Reading git-style change counts after a Python Agent SDK file write

To show how many additions, deletions and changes a written file has in git terms, or whether its status is `"added"` or `"modified"`, look in the `gitDiff` dict that the `Write` tool of the Python Agent SDK can return. The same dict supplies the `filename`, the `patch` text and, when one is available, the GitHub owner/repo as `repository`. Because the summary is optional and `repository` may be `None`, code should handle both gaps.

```python
def git_summary(output):
    diff = output.get("gitDiff")
    if diff is None:
        return None
    repo = diff.get("repository") or "unknown repo"
    return f"{repo}: {diff['filename']} {diff['status']} +{diff['additions']} -{diff['deletions']}"
```